Options in the scheduled task form can affect whether a task's runs reach the Compliance API. Adding a repository, a GitHub event trigger, or an API trigger, for example, creates a Claude Code cloud scheduled task. For Claude Enterprise organizations, the remote session list (the listing of cloud sessions) omits most runs of that kind of task, though it can include a run that belongs to a project in the new projects experience.